**Docker has to be up already before I use `act` with Claude Code Base Action, doesn't it?**

It does. Under its common issues, the contributing guide for Claude Code Base Action tells contributors to make sure Docker is running before using `act`, the tool from nektos/act. The project relies on Docker for running GitHub Actions locally. The guide's way to check whether Docker is running is this command:

```bash
docker ps
```

Run it first, and start Docker if it turns out not to be running.